**Q: Email-agent demo actions: what are the rules on failures, logs and AI calls inside a handler?**

The action-creator skill in Anthropic's claude-agent-sdk-demos repository gives Claude four pieces of guidance for the `handler`, the function that runs when a user clicks an action button. Always wrap operations in try-catch and return meaningful errors. Make success and failure messages human-readable. Use `context.callAgent()` for intelligent processing. Use `context.log()` for debugging and an audit trail. Here `context` is the `ActionContext` object passed to the handler.

The catch block in the skill's template combines the error handling, logging and message rules:

```typescript
} catch (error: any) {
  context.log(`Action failed: ${error}`, "error");
  return {
    success: false,
    message: `Failed: ${error.message}`
  };
}
```